The onboarding mock-up for a meeting-notes product has two text boxes, "Paste your Notion key" and "Paste your Linear key". The plan is to save whatever customers paste and let the agent use it against `mcp.notion.com` and `mcp.linear.app`.

That design is likely to fail on Claude Managed Agents. Those hosts are the services' hosted MCP (Model Context Protocol) servers, which typically require OAuth bearer tokens. A service's native REST API key comes from a different auth system. A Notion integration token beginning with `ntn_`, for instance, authenticates against Notion's REST API but will not work as a vault credential for the Notion MCP server.

Onboarding should obtain OAuth tokens for each MCP server instead. The product stores them in a vault, the Anthropic-managed credential store, as `mcp_oauth` credentials keyed by `mcp_server_url`, and attaches the vault with `vault_ids` when creating the customer's session.